# Exercise: read a Claude Managed Agents stream log

The event types below were logged from a Claude Managed Agents connection (beta header `managed-agents-2026-04-01`) that opted in to `agent.message` previews. The turn completed normally.

```text
session.status_running
span.model_request_start
event_start
event_delta
event_delta
agent.message
span.model_request_end
```

**1. Which lines would repeat if the turn made a second model request?**
Everything from `span.model_request_start` to `span.model_request_end` would recur in that order, with one `event_delta` for each text fragment. The `session.status_running` event appears once, at the opening of the turn.

**2. What does the `event_start` line contain?**
It holds the type and `id` of the event about to arrive, for example `{"type": "event_start", "event": {"type": "agent.message", "id": "sevt_01abc..."}}`.

**3. A logger prints `processed_at` for every line. Where is it missing?**
It is missing on `event_start` and `event_delta`. Unlike persisted events, they have no `processed_at` and no `id` of their own, only the `id` of the event they preview. They are also the two types in the log that break the `{domain}.{action}` naming convention.

**4. Could another delta for `sevt_01abc...` follow `agent.message` on this connection?**
No. The buffered event is the last thing a connection delivers for its `id`, and the connection emits at most one `event_start` for each `event_id`.

**5. What would an `agent.thinking` preview add?**
It would add an `event_start` marking that a thinking block has started, with no `event_delta` events behind it. The buffered `agent.thinking` event that closes the preview is a progress signal without thinking content.